**Worked example: a planning cycle with Search Console Skills - Automations.app**

Suppose a marketing team uses the Search Console Skills plugin by Automations.app, from the Claude marketplace, to plan its SEO (search engine optimization) work. The team has four tasks, and the order below is its own choice.

1. **Picking a direction.** The team has to settle on an organic-search growth strategy. It turns to `sc-brand-portfolio-strategy`, which assesses queries in brand, non-brand and ambiguous cohorts. The skill makes no claims about hidden queries or incremental lift.

2. **Deciding where editorial effort goes.** Next the team wants a list of content investments. The skill `sc-content-investment-brief` builds an editorial investment queue from four inputs: Search Console opportunity evidence, business relevance, effort and measurable acceptance criteria.

3. **Considering other languages.** Because the team is weighing multilingual SEO investment, it runs `sc-localization-rollout`. Working from Search Console and approved business context, this skill prepares an opportunity matrix of country, language and page locale.

4. **Preparing to report.** The team's click, session and conversion figures do not match. Before an SEO outcome report is created, `sc-click-session-reconciliation` explains the differences between authorized Search Console clicks, analytics sessions and business conversion events.

At the end the team holds four different results: a cohort assessment behind its choice of strategy, an investment queue, an opportunity matrix, and an explanation of why its three measurements differ.